The returns fold, recorded as v1 in the support-desk example run of Anthropic's anthropics/single-agent-loop-kit repository, merged the returns subagent into the main agent and made several related changes. Return eligibility was enforced inside the `create_return` tool. The returns route and the router rules were removed. The router, in turn, was permitted to answer and to call tools itself. These changes are listed in the run's `change.md` note under `results/v1/`.